The Messages API is where task budgets are offered on Claude Platform. A request there can set `output_config.task_budget`, an advisory token amount for a full agentic loop, in beta on select models and with the `task-budgets-2026-03-13` header. Claude Managed Agents has no task budgets. Developers who build on Managed Agents and want to cap spend use a different feature, session budgets.